# Questions developers ask about Claude Code 2.1.295

All answers describe the release of October 8, 2026.

**My machine has no managed settings. Can `/login` still go to my company's Claude apps gateway?**
Yes. The release began honoring `forceLoginMethod: "gateway"` and `forceLoginGatewayUrl` in your own user settings on such machines, and `/login` then opens on that gateway.

**Which Model Context Protocol (MCP) version do claude.ai connectors negotiate?**
On installs that fetch no flags, the default became 2026-07-28. Set `MCP_PROTOCOL_NEGOTIATION=legacy` to opt out.

**I have telemetry disabled. Why does the Artifact tool ask less often?**
It was aligned with other installs. The prompts before each read of someone else's artifact and each data edit gave way to the same five questions everyone else gets. Scheduled and Run now routine runs also stopped asking before they publish a new private artifact or update one of yours.

**Why did my sessions end soon after `claude agents` stopped?**
On macOS, or on Linux without the service installed, stopping `claude agents` with its background service leaves running sessions about a minute before they stop. A notice says so, and running the command again prevents it.

**What is the new warning from `claude plugin install`?**
It means the settings file the command writes to does not load. `enable`, `disable` and `marketplace add` give the same warning.

**Will a missing install line in my plugin's README fail validation?**
No. `claude plugin validate` prints a line to paste, and the exit code stays the same with or without `--strict`.